**A brewery drops the label writer and keeps the tasting notes**

A small studio sells two Claude-powered tools to craft breweries: one drafts bottle labels, the other writes tasting notes. One brewery cancels the label tool only, and the studio's developer wants to stop charging that brewery's Claude organization for it without touching the other product.

Both tools are separate apps using Linked billing, a part of the beta Claude Platform OAuth service in which a connection ties the customer's Claude organization to a user profile. The Claude Console has a control scoped to a single app:

1. Open the label app's **Overview** tab.
2. Find the brewery under **Linked customers**.
3. Open the row menu and choose **Unlink**.

Only the connection to the label app ends. The **Unlink** on the User profiles page would be the wrong choice, because it ends the profile's connections to every app you have.